**Letting docker commands skip the sandbox**

I want my agent's commands sandboxed in general, but the `docker` ones should run outside it. I'm using the Python Agent SDK. Does the model have to ask for that exemption each time?

**Answer:** It doesn't. List those commands under `excludedCommands` in your `SandboxSettings`. The value is a `list[str]`, and it defaults to `[]`, so nothing is exempt until you add an entry.

```python
from claude_agent_sdk import ClaudeAgentOptions

options = ClaudeAgentOptions(
    sandbox={
        "enabled": True,
        "excludedCommands": ["docker *"],
    }
)
```

Excluded commands bypass the sandbox restrictions and run unsandboxed automatically, with no model involvement. That differs from `allowUnsandboxedCommands`, a separate key under which the model requests to run a command outside the sandbox and the request falls back to the permissions system.